A climbing gym's agent checks class waitlists through the gym's own code. The handler replies only when the lookup succeeds and finds names, so an empty waitlist or a database error sends nothing back.

The `run` step of the TypeScript reference custom tool loop for Claude Managed Agents tries to answer in every case. It calls `callTool`, the developer's function, then passes a `user.custom_tool_result` to the loop's retrying `send` helper:

```typescript
let text: string;
let isError = false;
try {
  text = await callTool(call.name, call.input, signal);
} catch (error) {
  text = `Tool failed: ${error}`;
  isError = true;
}
await send(
  {
    type: "user.custom_tool_result",
    custom_tool_use_id: call.id,
    content: [{ type: "text", text: text || "(no output)" }],
    is_error: isError
  },
  signal
);
```

An empty waitlist is reported as `(no output)` with `is_error` false. A thrown error is reported as `Tool failed:` plus the error, with `is_error` true.